**F1 score and targets for sentiment analysis models**

F1 score is one of the quantitative metrics recommended for evaluating a sentiment analysis model, a model that classifies the feeling expressed in text. The recommendation comes from the Claude documentation that the Claude Cookbook guide "Retrieval augmented generation" (July 2, 2024) used as its knowledge base. A metric needs a specific target to go with it, and that guidance named two places to derive one: industry benchmarks and prior experiments.